A developer has installed a competition-math plugin for Claude and wants to read the exact wording its checking agents use, and how settings change from one model to another. In the math-olympiad skill, part of Anthropic's claude-plugins-official repository, the supporting material lives in four reference files:

- `references/verifier_patterns.md` holds the 12 adversarial checks.
- `references/adversarial_prompts.md` holds ready-to-use verifier prompts.
- `references/presentation_prompts.md` holds beautification prompts and a LaTeX template.
- `references/model_tier_defaults.md` holds the per-model configuration.

For the verifier wording, the developer opens `references/adversarial_prompts.md`, with `references/verifier_patterns.md` beside it for the checks. For the per-model settings, `references/model_tier_defaults.md` has the full details behind the skill's summary table, which lists solver counts, verify passes, abstention thresholds and presentation effort for Haiku, Sonnet and Opus.